Price quotes from freight carriers can take a long time, so a shipping-quote assistant lets Claude carry on while a lookup is pending. The developer, whose organization has zero data retention (ZDR), asks whether a pending call leaves anything stored at Anthropic.

The mechanism is async tools on the Claude Messages API (`/v1/messages`): the wait tool, or tool results with `status: "running"`. The answer depends on whether the request uses a message thread (`thread`).

Without a thread, async tools add no storage of their own, and they are ZDR eligible under Legacy ZDR and EFS ZDR. On a thread, the thread's own retention applies to the whole conversation, calls still running included, and threads are not ZDR eligible. The assistant stays within its arrangement by sending the full conversation without `thread`. Async tools are not HIPAA eligible.